**Q: I listed our approved hosts in `allowedDomains` in Claude Code's managed settings. Can a developer get around the list by pointing the sandbox at their own proxy?**

Yes, unless you lock it. Traffic that a developer routes through their own proxy port bypasses both your managed allowed domains and your managed denied domains. The fix is `network.allowManagedDomainsOnly` set to `true` in the `sandbox` object:

```json
{
  "sandbox": {
    "enabled": true,
    "network": {
      "allowManagedDomainsOnly": true,
      "allowedDomains": ["git.example.com", "packages.example.com"]
    }
  }
}
```

That one key locks four things against developer changes: `network.allowedDomains`, `WebFetch(domain:...)` allow rules, `network.httpProxyPort` and `network.socksProxyPort`.